Olu is the operations person at a regional gym chain, and the marketing team has asked him to set up a Claude plugin for running their ads. His first question is practical: how does the plugin get access to the company's advertising accounts, and what does he need to have ready?

The Adspirer plugin connects to a user's advertising accounts via OAuth 2.1 authentication, and that connection goes through the user's Adspirer account. So the link involves two pieces on Olu's side: an Adspirer account and the advertising accounts it connects to. The platforms in question are Google Ads, Meta Ads, TikTok Ads and LinkedIn Ads. With a platform connected, the team can run the plugin's `/campaign-performance` command, which pulls metrics across any connected platform.